Six pieces of information go into an offer letter drafted with Anthropic's `human-resources` plugin: which position is being filled, its level such as Junior, Mid, Senior or Staff, where the person will be based, the pay (base salary, equity and any applicable signing bonus), when they should start, and whom they will report to. Users who lack some of these are told, "If you don't have all details, I'll help you think through them." The command that requests these inputs is `/draft-offer`.